Diego's colleague shared a project-timeline artifact, a page published through Claude, and gave him edit access. Diego wants Claude Code to correct the dates on that very page without producing a duplicate, and he wants to know who will see it.

Claude Code 2.1.275 (September 17, 2026) improved the Artifact tool on both counts. Its guidance has Claude update a shared artifact in place when the user was given edit access, instead of publishing a separate copy. Publish and read results also say who can open the page and what the owner's Share menu offers.

If Diego later publishes an artifact of his own, he meets a third change from that release: on a first publish, the Artifact tool asks for a one-word tab icon, where it previously asked for an emoji favicon.